After switching an executor (the model that runs the request) to Claude Sonnet 5.5, a 400 from the Claude API may trace back to the advisor. Claude Sonnet 5, Sonnet 4.6 and the Claude Opus versions 4.6, 4.7 and 4.8 cannot advise a Claude Sonnet 5.5 executor. The value to inspect and change is the advisor tool's `model`.